**Headers accepted by List Credentials**

List Credentials, the beta Claude API endpoint `GET /v1/vaults/{vault_id}/credentials` that lists a vault's credentials, accepts three optional headers. `anthropic-version` is a string, `anthropic-beta` is an array of beta names, and `anthropic-workspace-id` is a string. Anthropic's example requests for this endpoint, on the Claude API, Claude Platform on AWS and Google Cloud (Anthropic managed), all send these two values:

```
anthropic-version: 2026-10-21
anthropic-beta: managed-agents-2026-04-01
```